**`ConsoleSpanExporter` with the Anthropic Python SDK**

`ConsoleSpanExporter` prints each OpenTelemetry span to the console, which lets you see the Anthropic Python SDK's spans before any observability platform is connected. Wrap it in a `SimpleSpanProcessor`, add that to a `TracerProvider`, register the provider and make an ordinary call:

```python
from anthropic import Anthropic
from opentelemetry import trace
from opentelemetry.sdk.trace import TracerProvider
from opentelemetry.sdk.trace.export import ConsoleSpanExporter, SimpleSpanProcessor

provider = TracerProvider()
provider.add_span_processor(SimpleSpanProcessor(ConsoleSpanExporter()))
trace.set_tracer_provider(provider)

client = Anthropic()

message = client.messages.create(
    model="claude-opus-5-6",
    max_tokens=1024,
    messages=[{"role": "user", "content": "Hello, Claude"}],
)
print(message.content)
```

One `anthropic.messages.create` span appears in the console.